An infrastructure engineer at a food-delivery company maintains an offboarding service in Go. It must walk through every person in the company's Anthropic organization to spot former staff, and it should report a failure if the walk breaks partway.

The member list belongs to Claude Platform's Admin API, available in SDK releases from August 26, 2026 on. The Go SDK provides `ListAutoPaging`, which returns an iterator that fetches more pages as needed:

```go
users := client.Beta.Organization.Users.ListAutoPaging(ctx, anthropic.BetaOrganizationUserListParams{Limit: anthropic.Int(10)})
for users.Next() {
	user := users.Current() // ...
}
if err := users.Err(); err != nil { /* handle */ }
```

`Next()` advances the loop and `Current()` returns the member at that position. After the loop ends, `users.Err()` is the error check. The engineer handles that error before the service acts on its list of former staff.